august Digital Twins, a connector in the Claude plugin marketplace, includes seven survey tools: `design_survey`, `create_survey`, `get_survey`, `get_survey_progress`, `get_survey_results`, `cancel_survey` and `list_surveys`. The connector lets a user send surveys to whole segments of digital twins, which august describes as models of a company's users trained on that company's own data.